**Is there anything official for picking a Claude stream back up, or is prompting the model to continue the only way?**

There is a beta feature of the Claude Messages API called Resumable Messages. It applies when the request enables it, and it gives two situations their own recovery steps.

The first is a stream that hits `max_tokens` or the server timeout. It ends with a stop reason, and when the `message_delta` event includes a resumption token, you can resume the stream. The server timeout sometimes ends in a `timeout_error` instead.

The second is a stream that fails on a request which itself sent a resumption token. Repeat that request using the same token.

Keep the beta status in mind when you plan around it.